**Confirming that the primary diagnosis is covered**

A prior authorization request may carry several ICD-10 diagnosis codes, some matching the policy's covered indications and others describing secondary conditions or comorbidities. The Prior Authorization Review skill in the anthropics/healthcare repository has Claude separate these two groups in a displayed summary and verify coverage of the primary diagnosis. That instruction comes from the Code Alignment Check, which is the seventh step in Subskill 1, Intake & Assessment.